**Does Claude Tag read-only mode break API automation?**

*We sync Claude's Slack settings from a repo. I've avoided read-only mode because I assume it would reject our sync job's writes too. Right?*

No, read-only mode doesn't block Claude Tag API requests, so your job can keep updating channels and workspaces. The mode targets manual edits. It stops people from turning Claude on by hand, and it stops most manual changes between runs of a version-control sync. "Most" is the accurate word, so each run should still compare stored values with your configuration.

An organization owner is the one who turns read-only mode on, so ask them to do it. The Claude Tag API itself is in beta and limited to Claude Enterprise organizations.